Pointing the Claude add-ins for Excel, PowerPoint, Word and Outlook at a gateway with `azure_base_url` does not remove the need to identify the Microsoft Foundry resource. The resource that sits behind the gateway must still be named, and the required parameter for that is `azure_resource_name`. The credential depends on the sign-in mode. If users authenticate with their own Microsoft Entra ID tokens (keyless sign-in), the manifest carries no key. Otherwise, the key that the gateway expects in the `x-api-key` header is supplied through `azure_api_key`.